An administrator who wants to stop Claude Code from updating itself while plugins continue to auto-update needs two entries in the managed settings `env` block:

```json
{
  "env": {
    "DISABLE_AUTOUPDATER": "1",
    "FORCE_AUTOUPDATE_PLUGINS": "1"
  }
}
```

If the goal is to halt both kinds of update across the organization, covering Claude Code itself and plugin auto-update for all marketplaces (plugin catalogs), the first entry is enough: `"DISABLE_AUTOUPDATER": "1"`. One exception remains in either case, because that variable doesn't apply to plugins whose source type is `command`.